In its Founder's Playbook, a 2026 guide to AI-native startups, Anthropic argues that AI "has above all leveled the playing field around who can launch a startup or build a product." The guide gives a mechanism for this. Integrating the tools, platforms and systems needed to bring an idea to life once involved steep learning curves, even for experienced technical founders, and AI has eradicated those curves.